**Keeping the thinking with the student**

In the clinical education model, the student does the thinking while the tool handles the heavy lifting around it. Four features attached to each skill's output are meant to support that division: ethical reminders fitted to the task, prompts listing specific items to fact-check before reliance, `[UNCERTAIN: ...]` indicators in place of guesses, and a label stating that the AI-assisted work requires student analysis and attorney review. The README of Anthropic's Claude for Law School Clinics plugin calls these its built-in safeguards.